**Turning regulatory requirements into scan checks**

Regulatory requirements can be written as a category for an automated security audit to check. One worked case has three bullets: absent data portability APIs, absent data retention limits, and personal data processed with no consent mechanisms. The documentation for custom security scan instructions in the Claude Code Security Reviewer GitHub Action presents it as its compliance-focused example, titled "GDPR Compliance".

```
**GDPR Compliance:**
- Personal data processing without consent mechanisms
- Missing data retention limits
- Lack of data portability APIs
```